**We run Claude Code through a company gateway and it warns that the streaming response ended before any complete data was received. It retries fine, so I assume I can ignore it?**

It's worth fixing, because every affected request goes out twice. Claude Code first makes the streaming attempt, which comes back empty, and then repeats the request without streaming. The warning `Streaming response ended before any complete data was received` usually points to a proxy or gateway that consumes or transforms the streaming response body while it travels back to Claude Code.

Ask whoever runs the gateway to change that. Any proxy or gateway sitting between Claude Code and your model provider should be configured to forward streaming response bodies, along with their headers, unmodified.